A team whose Ruby service needs the same refusal fallback as its Java service might be tempted to convert the Java code. The better source for Ruby is code already written in Ruby against Anthropic's Ruby SDK, because it shows that language's exact syntax. Runnable refusal-fallback programs of this kind exist for Python, TypeScript, Java, Go, Ruby, C# and PHP, though not for Rust. Each set is stored in the `examples/` directory of that language's Anthropic SDK repository on GitHub, such as `https://github.com/anthropics/anthropic-sdk-ruby`.